**I'm about to order quartz countertops and I'm nervous. Can Claude dig into how these brands hold up first?**

Use Claude's Research feature for that. Research lets you learn more about products and materials before you commit to buying them. If Claude has already built you a renovation spreadsheet, continue the same conversation and point at the options you are considering.

For quartz countertop brands, useful questions include what contractors say about installation issues, whether staining or etching complaints are common after a few years, and whether any of the brands have had quality problems or recalls. A prompt can begin, "Research the quartz countertop brands in my mid-range package," and then list those questions.